# Pre-launch checklist for a product that uses Claude's browser use tool

The browser use tool is a stable client toolset on the Claude API, Amazon Bedrock, Claude Platform on AWS, Google Cloud, and Microsoft Foundry. It isn't currently available in Claude Managed Agents. "Client" means that your own code, the executor, performs every browser action. One entry in the `tools` array of a Messages API request turns it on:

```json
{ "type": "browser_toolset_20260801" }
```

**Environment**

- [ ] The browser and the executor live in a dedicated container or virtual machine with minimal privileges.
- [ ] The browser profile is fresh and stores no credentials.
- [ ] Sensitive filesystems and internal networks are unreachable from that environment.
- [ ] Every other tool running beside the browser gets the same isolation.

**Network**

- [ ] A domain allowlist limits reachable hosts, and the network layer enforces it.
- [ ] The `navigate` handler checks the allowlist again after redirects.
- [ ] Loopback, link-local, and private address ranges are blocked, unless the task needs them.

**Member tools**

The entry declares 31 member tools, the individual actions such as `navigate` or `left_click`. Four are off by default and appear only once enabled: `javascript_exec`, `file_upload`, `read_console`, and `read_network`.

- [ ] `javascript_exec` stays disabled unless the product needs it.
- [ ] `file_upload` stays disabled unless the product needs it.

**Users and traffic**

- [ ] The team understands that visited sites see the executor's network identity, because the browser runs in your environment.
- [ ] The team understands that page content reaches the Claude API only through the tool results the executor sends back.
- [ ] End users have been told the relevant risks and have consented before browser use is enabled.